Under fine-grained tool streaming, the Claude API forwards tool input with no buffering or validation, so your client may end up with partial or invalid JSON. A `max_tokens` stop reason can also end a parameter midway. Collect the fragments, wrap the parse in a guard, and plan for input that won't parse, which can be returned to Claude. In Python:

```python
import json

def parse_tool_input(input_json: str):
    try:
        return json.loads(input_json)
    except json.JSONDecodeError:
        return None  # unparseable: handle it, or return it to Claude
```